The `rating` field in a Compliance API Security posture endpoint response holds a control's result. It takes one of four identifiers: `passed`, `failed`, `not_attested`, or `descriptive`. Every control that the response lists also carries its `id` and its `display_name`. A control is one recommended setting or practice from the claude.ai Security posture page, and its identifier is the same for every organization. `not_attested` marks a manual control with no attestation in effect, and `descriptive` marks a control that is not rated.